When a split by sales channel applies to the company being modeled, Claude divides its revenue among direct sales, e-commerce/online, wholesale/partner, retail stores and other channels. Retail gets extra detail: one row for company-owned store revenue, one for store count and one for sales per store. This conditional table is the Revenue by Channel template of Anthropic's initiating-coverage skill, found in the Task 2 financial modeling workflow of the equity-research plugin in the `anthropics/financial-services` GitHub repository.